The inbox-manager skill in Anthropic's Small Business plugin tells Claude how to order the "Needs you" bucket, which holds emails the owner must personally act on. Items are ranked by consequence, not by arrival time. The test is to ask what happens if an item is missed for 24 hours. In the skill's own example, a license lapsing on Friday outranks a vendor question from an hour ago, even though the vendor email is newer.